**Windsor.ai for Social Media: what can it post outside Instagram?**

The Claude marketplace listing for the Windsor.ai for Social Media plugin names four other destinations, each with its own post types. Facebook Pages take text and photo posts, and LinkedIn company pages take the same two types. For Threads, the listing names text and image posts. For Google Business Profile, it names local posts. On Facebook and LinkedIn the listing refers specifically to Pages and company pages. All of this publishing is done from Claude through Windsor.ai, and it concerns organic social media, meaning unpaid posts.